**Why registry installs fail in a Claude Code setup script**

Any package install in a Claude Code cloud environment's setup script has to reach a registry over the network. If the environment's access level is **None**, an install from a registry fails when it doesn't use a network secret. To let the script fetch from npm, PyPI, RubyGems, crates.io, and other common registries, use the default **Limited** level and make sure **Allow package managers** is checked.